No errors in the first minute after an allowlist edit does not mean the new list is complete. An address that was left out shows up as 403 responses in the organization's applications, and the fix is to add it. Those responses may arrive late, because additions and removals sent through the Claude IP allowlist Admin API (beta) need up to 15 minutes to reach traffic, and certain Claude Enterprise connections need more time still.